# Lab exercise: Claude Sonnet 5.5 and `computer_20251124` through InvokeModel

**Aim.** Build the request body for computer use (Claude's screenshot, mouse, and keyboard tool) with Amazon Bedrock's InvokeModel API (`bedrock-runtime`), then account for its tokens.

**Background.** The beta version `computer_20251124` is for Claude Opus 5, 4.8, 4.7, 4.6, and 4.5; Sonnet 5 and 4.6; Fable 5.1 and 5; and Mythos 5.1 and 5. Opus 4.5 is deprecated on Anthropic-operated platforms. Sonnet 5.5 is absent from that list, yet on Amazon Bedrock it accepts this version, as do Opus 5.5, Haiku 5.5, Fable 5.2, and Mythos 5.2.

**Task 1.** Place the beta value. InvokeModel expects it in the body's `anthropic_beta` array rather than in a header. The relevant part of the body looks like this:

```json
{
  "anthropic_beta": ["computer-use-2025-11-24"],
  "tools": [
    {
      "type": "computer_20251124",
      "name": "computer",
      "display_width_px": 1024,
      "display_height_px": 768,
      "display_number": 1
    }
  ]
}
```

The beta Messages API reference documents the parameters of this version and of `computer_20250124`.

**Task 2.** Suppose you add the bash and text editor tools. Does the array need more entries for them? It does not: the beta value is required by the computer use tool alone.

**Task 3.** List what the session will be billed for under standard tool use pricing. Besides the tool's fixed overhead, your list should include screenshot and zoom images in tool results (billed as image input), other execution results returned to Claude, and the separate token costs of bash and the text editor.

**Task 4.** Read `usage` in a response to get that request's exact token count. For an estimate ahead of time, the platform provides the token counting endpoint.